**Runbook: preparing access for a new engineer with the `ant` CLI and the Claude Admin API**

The Claude Admin API manages an Anthropic organization rather than sending messages. Its `ant` commands begin with `ant beta:organization`, and an Admin API key (`sk-ant-admin...`) in `ANTHROPIC_API_KEY` covers most endpoints.

**1. Confirm the organization.** Organization info has no colon sub-resource, so a space comes before the verb. The command corresponds to `GET /v1/organizations/me`.

```bash
ant beta:organization retrieve
```

**2. Check who is already present or invited.** Members and invites are separate resources, at `/v1/organizations/users` and `/v1/organizations/invites`.

```bash
ant beta:organization:users list --limit 10
ant beta:organization:invites list
```

On the member list, `--limit` caps the number of results, so a value of 10 can hide the person being looked for.

**3. Pick the right verb for the organization.** The `:users` commands are `list`, `update` and `remove`; `add` is not among them. The `:invites` commands are `create`, `list` and `delete`. The Python SDK offers the same method sets on `client.beta.organization.users` and `client.beta.organization.invites`.

**4. Grant workspace membership.** Here `add` does exist. Workspace members are nested under their workspace at `/v1/organizations/workspaces/{id}/members`, and `ant beta:organization:workspaces:members` takes `add`, `list`, `update` and `remove`. Python reaches them through `client.beta.organization.workspaces.members`.

**5. Tell the engineer the workspace's limits.** Rate limits are the second resource nested under a workspace. Use `ant beta:organization:workspaces:rate-limits list`, which is backed by `GET /v1/organizations/workspaces/{id}/rate_limits` and matches `client.beta.organization.workspaces.rate_limits` in Python.